**Risk register: launching a feature that depends on Linked billing**

Scope: our product will bill Claude API requests to each customer's Claude organization through Linked billing, which is available in beta on the Claude API.

**R1. The platform is prerelease.**
Claude Platform OAuth is a Beta Service. Anthropic provides it under our agreement (for example, the Commercial Terms of Service) and the Service Specific Terms. During the beta its endpoints, parameters and behavior can change, and it might not be suitable for production use.
*Response:* keep the integration in one module and have the product owner accept this risk in writing.

**R2. A billed request lacks the beta header.**
Requests that send `billing_policy` must include the beta header `user-profiles-billing-2026-10-01`. No other request needs it.
*Response:* add the header in the same function that adds `billing_policy`.

**R3. A team selects an unsupported model.**
*Response:* validate against this allowlist of supported models.

```python
LINKED_BILLING_MODELS = {
    "claude-fable-5-2", "claude-fable-5-1", "claude-fable-5",
    "claude-mythos-5-2", "claude-mythos-5-1", "claude-mythos-5",
    "claude-mythos-preview",
    "claude-opus-5-6", "claude-opus-5-5", "claude-opus-5",
    "claude-opus-4-8", "claude-opus-4-7", "claude-opus-4-6",
    "claude-opus-4-5-20251101",
    "claude-sonnet-5-6", "claude-sonnet-5-5", "claude-sonnet-5",
    "claude-sonnet-4-6",
    "claude-haiku-5-5", "claude-haiku-4-5-20251001",
}
```

**R4. We ship without confirming who pays.**
*Response:* run the whole flow against a test customer first. The test customer is a second Claude organization of our own, which lets us check which organization is charged. It qualifies only if it pays Anthropic directly, by invoiced billing or with credit that can pay for these requests.